A graduate student setting up an AI agent for his lab installs packages and downloads models freely, reasoning that merely installing or loading something is harmless. His supervisor asks for evidence either way. Anthropic's guide "Zero Trust for AI Agents" gives two cases under tool supply chain risks, which affect MCP (Model Context Protocol) servers, API integrations and agent frameworks. The PyTorch dependency confusion attack demonstrated how malicious packages can exfiltrate sensitive data, including SSH keys, during installation. Separately, security researchers have discovered approximately 100 malicious AI models on major platforms, including models that initiate reverse shell connections when loaded; a reverse shell is a connection that gives an attacker remote control. In those cases, the harm came at the install or load step.